**Q: Does Claude Tag get any better at working with a particular team, or is it the same on day sixty as on day one?**

It adapts. Claude Tag, which lets Claude follow along in a channel of a team workspace like Slack, learns your team's styles and preferences, so you can give it harder tasks over time. While it follows a channel it can also remember important details and save the instructions people give it, which spares the team from explaining the same things repeatedly. Claude Tag is available for Team and Enterprise accounts.